An events-ticketing company gave its Claude agent a home-built tool that reissues tickets. The tool is served by a worker on the company's own machines, and that worker's SDK dependency was pinned months ago. A developer is about to change the tool's setting to `always_ask`, and a colleague suggests trying `auto`.

For Managed Agents (beta) in a self-hosted environment, where tool execution happens on infrastructure you control, there is an order to follow. Upgrade the SDK that serves the custom tool first, and only afterwards set `auto` or `always_ask` on that tool. The requirement covers both values. The SDK in question is the one inside the process serving the tool, so updating only the script that edits the agent's configuration does not address it. For this company, the worker's pinned dependency gets bumped and redeployed before the setting changes.